# Design note: a retrying client for Bundle Domain creation

Our provisioning script adds Bundle Domains, the allow or block network rules of a Claude Tag Bundle, through the Claude API's beta Create Bundle Domain endpoint. It uses plain HTTP from Python.

**Retries.** The request may be repeated after a timeout or a 5xx. A repeat gets HTTP 409 when the rule was already stored, and the code `domain_already_exists` says the Bundle has a rule with the same `match` and `action`. The script treats that as the desired state.

```python
import requests

def create_domain(url, headers, body, attempts=3):
    for _ in range(attempts):
        try:
            r = requests.post(url, headers=headers, json=body, timeout=30)
        except requests.Timeout:
            continue
        if r.status_code >= 500:
            continue
        if r.status_code == 200:
            return r.json()
        code = (r.json()["error"].get("details") or {}).get("error_code")
        if code == "domain_already_exists":
            return None
        raise RuntimeError(f"{r.status_code} {code}")
    raise RuntimeError("attempts exhausted")
```

**No retry on 400.** The script raises and reports `error.details.error_code`. The create-only code `domain_limit_exceeded` means the Bundle cannot hold more rules. The other 400 codes are `bundle_attachment_not_supported`, `bundle_on_call`, `cmek_not_ruled_out`, `cmek_operation_unsupported` and `credential_host_restricted`.

**What we record.** Success yields a `BetaClaudeTagBundleDomain` object with `type` equal to `"bundle_domain"`, `id`, `action`, `bundle_id`, `match`, `created_at`, `updated_at` and `read_only`. When `read_only` is true, this API can neither update nor delete the rule.

**What we never send.** The returned `match` contains `condition`, a CEL expression that covered requests also fit, or null if there is none. This API cannot set it, so request bodies leave it out.